An identity engineer is testing a new MCP server by URL, with no catalog entry, and wants its tokens tied to the client that presents them.

In `mcpdo`, the experimental MCP Inspector connection client, `--dpop` sender-constrains the server's tokens for that connection using DPoP, defined in RFC 9449:

```bash
mcpdo connect @api https://example.com/mcp --dpop
```

For an ad-hoc target such as this URL, the flag is the only way to turn DPoP on. If she later adds the server to the catalog (by default `~/.mcp-inspector/mcp.json`), setting `oauth.dpop: true` on the entry has the same effect and makes the flag unnecessary. DPoP set this way also applies under enterprise-managed authorization.